The engineer who connected Claude to a seafood wholesaler's catch-tracking app has left, and the successor finds a wrong address in an install of uncertain age. Before changing anything, the successor needs to know whether the standard fix applies.

That depends on whether the Claude Enterprise MCP tunnel is a research preview tunnel in claude.ai. An Owner opens its page from **Organization settings > Tunnels** and looks for any one of three signs: a **Beta** badge, a **Beta token**, or a missing **Connect tokens** section.

For a research preview tunnel, the procedure for correcting a wrong domain or ID applies only on release 3.0.0 or later. If the install runs an earlier release, the successor follows the upgrade from research preview or contacts the company's Anthropic account team.